# Troubleshooting: AWS refuses `AssumeRoleWithWebIdentity` for Claude Tag

**Applies to:** an AWS role connected through Claude Tag's **Federated agent access**, where Claude presents an Anthropic-issued identity token to AWS STS (Security Token Service) to obtain credentials for the role.

**Symptom.** In the thread, Claude reports `injection failed` with HTTP 502. CloudTrail has an `AssumeRoleWithWebIdentity` event for the role, and the event carries an error code.

**Cause.** STS declined to issue credentials because the trust relationship between the role and Anthropic's issuer is set up incorrectly.

**Fix by error code.**

- `InvalidIdentityToken` points at the IAM OIDC identity provider. Its URL must be exactly `https://identity.anthropic.com/agents`, `/agents` path included. AWS shows the URL without `https://`. The provider's audience list must contain `sts.amazonaws.com`.
- `AccessDenied` points at the trust policy. Condition keys must begin with `identity.anthropic.com/agents:`. The `aud` condition must be `StringEquals` on `sts.amazonaws.com`. The `sub` condition must match the token's subject in one of two ways: `StringEquals` on this agent's full subject, or `StringLike` on `wimse://identity.anthropic.com/org/<your organization ID>/agent/*`. Confirm that a full subject begins with your **Subject prefix**, `wimse://identity.anthropic.com/org/<your organization ID>/agent/`, before you add it. A role that was deleted or renamed produces the same code.
- Any other code is described in AWS's STS documentation. When both the provider and the trust policy check out, the token itself is fine.

**No event to read?** If the reason says the sign-in was refused but CloudTrail holds no matching event, you have no code to narrow the search, so review the settings for both `InvalidIdentityToken` and `AccessDenied`.